AirOps changed its product from a workflow tool into an agent runtime built on Claude and the Claude Agent SDK. The company had begun with Claude's API for content workflows and then adopted the SDK to push further. Its earlier workflow builder depended on a person to identify which page was underperforming, decide what to do, trigger the workflow and verify the output. That approach works for dozens of pages, but most teams need to scale to thousands of pieces of content across multiple brands, channels and competitive contexts that shift daily.